A proxy reviewer at a behavioral health provider wants a written reason for every allowed host. He sees two Anthropic entries on the request for Claude Desktop, suspects that they overlap, and proposes approving just one.

The two hosts do different jobs, and the Cowork (local mode) setup under the HIPAA configuration on Claude Enterprise depends on both. Claude Desktop uses `claude.ai` for sign-in, the Claude Desktop interface, and the organization's settings. It uses `api.anthropic.com` for Claude API requests, update checks, and the status that tells Claude Desktop the HIPAA configuration is on.

That last purpose belongs in his written justification, because the status comes through `api.anthropic.com` and not the sign-in host. He should allow both through the proxy and firewall over HTTPS on port 443, together with `downloads.claude.ai`, the third host that the setup depends on.